**Can my `confirm` function tell that a click is about to buy something? If not, which browser actions should go to a human?**

It can't. In the browser toolset of the Anthropic Python SDK (`browser_toolset_20260801`), the `confirm` approval callback sees three things: the member tool being called, its input and the tab's URL. What a click will cause on the page is not among them.

Gate by member and by site. Send `javascript_exec` and `file_upload` to a person on every site. On sites where a purchase, a message or accepting terms can happen, also ask about clicks, `type`, `key` and `form_input`. Return `True` for the calls you don't gate, since any other answer refuses them.